An engineering team may use Claude Code every day and still be absent from its organization's analytics results. One explanation is the route the team takes to the tool. Claude Code usage that goes through Amazon Bedrock is not returned as Claude Code activity by the Claude Enterprise Analytics API. Low or missing figures for such a team reflect this known limitation, so they don't show how much the team relies on Claude Code.